**Q: Beyond raw audio and video, what else do Zoom's Video SDK samples for Windows cover? I'm after recording, captions and ideally a full interface to look at.**

A: All three have a sample, according to the samples guide in the Zoom plugin for Claude. VSDK_CloudRecording starts and stops Zoom cloud recording. VSDK_TranscriptionAndTranslation shows live transcription with real-time captions. VSDK_DuilibDemo2 is the full UI demo, a complete GUI application. Two more may be useful: VSDK_ServiceQuality reports network statistics for quality monitoring, and VSDK_RTMSDemo demonstrates RTMS integration, which the guide describes as real-time messaging. The official repository for these samples is https://github.com/zoom/videosdk-windows-rawdata-sample.